Sorting unread Outlook mail into noise, messages Claude can handle, and messages that need personal attention is the job of triage in the Claude for Outlook add-in. A person hoping to apply it to a team's shared mailbox, or to a colleague's mailbox opened as a delegate, cannot do so, because both kinds are unsupported. Searching, triaging, and moving messages all stay within the user's own mailbox.